**Inputs, outputs and memory: what are my options?**

*Hi! Sketching an architecture for self-hosted Claude Managed Agents, with workers that we run ourselves. I need to draw how data enters a session, how results come out, and how an agent remembers things next time. What goes on the diagram?*

For data movement, draw two paths: the sandbox's working directory and the Files API. Data reaches a session and leaves it through one of those. Memory across sessions is a separate feature, covered by the hosted agent memory guide, and it puts one requirement on your side. Because you run your own workers, each needs a `/mnt/memory` directory that it can write to. Add that directory to your worker setup.